A construction-inspection tool sends Claude a scanned site report plus dozens of photos in one request. The developer counted tokens, found plenty of room, and assumed any bundle would fit. The tool runs on Claude Models on Google Cloud (Google managed), the offering Google operates within Agent Platform.

Two separate ceilings apply here. The first is the context window, measured in tokens. On this offering, Claude 4.6 and later models and Claude Mythos Preview have a 1M-token context window, and other Claude models, such as Claude Haiku 4.5, have 200k tokens. The second ceiling is request size: Agent Platform limits request payloads to 30 MB.

Large documents or many images can reach 30 MB before the token limit. Moving from a 200k-token model to a 1M-token model such as Claude Sonnet 4.6 doesn't change the payload cap, so the tool has to watch megabytes as well as tokens.